**If I spot a dangerous tool call while iterating the Claude Python tool runner, can I just `break`?**

Leaving the loop does stop the function, but the call stays pending, so close the runner first:

```python
for message in runner:
    if is_dangerous(message):  # your own check
        runner.close()
        break
```

The Python SDK's tool runner (beta) yields each assistant message before the tools run, which gives you that window. What does not work is `runner.append_messages(message, tool_results)`: even with your own results appended, the tool function still runs. To refuse a call on the runner, put the check inside the tool function and return a "user declined" result. A manual loop is the recommended design for human approval.